Support tickets at a boat-charter company say "project not found" for two different reasons, but the internal usage viewer shows one generic warning. The developer wants to tell staff whether they mistyped something or picked a project that cannot be filtered.

Claude's Compliance API distinguishes the cases on `GET /v1/compliance/apps/sessions/remote`, the list of remote (cloud-run) sessions. Both are 400 `invalid_request_error` responses with different messages:

```text
project_ids[] holds a value that is not a valid project id.
```

Here the value is not a valid project ID, so it needs correcting.

```text
project_ids[] does not take this kind of project yet. Each session names its project in claude_project_id.
```

Here the ID identifies a classic project, whereas the filter takes only projects in the new projects experience. For those, list without the filter and match `claude_project_id`, bearing in mind that this list omits some sessions.